Some Claude API responses begin with a tool call and contain no leading text for a person to read. The application can still use that output, so the wait for something usable ends when the tool call starts. In a chat reply, the same wait ends at the first text. One latency measure covers both cases because it is defined by usability to either a person or the application: time to first visible output.